**A `403` from the MCP Inspector on a custom hostname**

Opening the MCP Inspector web client under an unrecognized hostname returns `403`, even for the page itself at `GET /`. Port numbers play no role, since only the host is compared. Accepted without extra setup are `localhost`, `*.localhost` names, IPv4 and bracketed IPv6 literals, and the bind host. Another name passes when it is the hostname of an `ALLOWED_ORIGINS` entry or is listed in `MCP_INSPECTOR_ALLOWED_HOSTS`. A webhook tunnel's hostname must not be added to either, as that would serve the page and its API token to anyone with the URL. The mechanism is the `Host` header allow-list, which precedes every route.